Keeping Legacy zero data retention (Legacy ZDR) while using supported Claude models that require data retention, known as Covered Models, is possible for some organizations. Legacy ZDR has to be in place already, the organization has to be for internal use, and HIPAA readiness can't be turned on. The mechanism is the data retention exemption, which companies request through the application for Enterprise Frontier Safeguards, Anthropic's beta program. Getting it won't switch Legacy ZDR on for anyone, and an exemption obtained through that application leaves Cyber Verification Program requests uncovered.